After adding a destination for OpenTelemetry API tracing on Claude Platform, a developer may want to look at the destination's state and the health of its delivery. The beta, organization-level telemetry destinations API carries response fields for these two things. Their exact names are `state` and `delivery_health`, the second written in lowercase with an underscore.